An architecture-software company wants a weekly report generated by script. One half covers the organization's overall Claude usage and spending. The other half covers how its engineers work with Claude Code. The developer assigned to it asks whether one data feed serves both halves.

Claude Platform shipped two separate APIs for programmatic monitoring in 2025. The Usage and Cost API, released on August 18, allowed administrators to programmatically monitor their organization's usage and cost data, which fits the first half. The Claude Code Analytics API, launched on September 10, gave organizations programmatic access to daily aggregated usage metrics for Claude Code, including productivity metrics, tool usage statistics, and cost data. That fits the second half. Because the Claude Code Analytics API figures are aggregated by day, the script would collect seven days of metrics for each weekly report.